Recreating a whole Secret to add one value would be clumsy, and the engineer for an airline crew-scheduling tool doesn't want to lose the keys already in it. She runs self-hosted Claude Managed Agents on Kubernetes and needs to store the SMTP password.

First she runs this on its own, types the password and presses Enter, which keeps it out of shell history:

```bash
IFS= read -rs SMTP_PASSWORD
```

A merge patch then adds `CMA_MAIL__PASSWORD` and keeps the Secret's other keys:

```bash
[ -n "$SMTP_PASSWORD" ] && printf '{"data":{"CMA_MAIL__PASSWORD":"%s"}}' "$(printf %s "$SMTP_PASSWORD" | base64 | tr -d '\n')" \
 | kubectl -n cma-server patch secret cma-server-keys --type merge --patch-file /dev/stdin
unset SMTP_PASSWORD
```

Success prints `patched`. If `server.secretName` is set, its value replaces `cma-server-keys`. If the values file has `earlierNames: true`, the earlier names apply.